**Q: Can the function behind my Claude Agent SDK custom tool just return a string?**

No, it has to return an object. That function is called the handler. It is async, it runs when Claude calls the tool, and it receives the validated arguments. The object it returns has one required field and two optional ones:

* `content` (required): an array of result blocks.
* `structuredContent` (optional): a JSON object with the result as machine-readable data.
* `isError` (optional): set to `true` to signal that the tool failed.

To send back a string, put it in a text block inside `content`. In TypeScript that looks like this:

```typescript
return {
  content: [{ type: "text", text: "Temperature: 61°F" }]
};
```